The business-pulse skill in Anthropic's small-business plugin delivers a full pulse page in addition to the snapshot shown in chat, never as a replacement for it. The page's format follows the `Output preference` stored in the owner's `## Business context` block, and the skill says never to default to a markdown file. The default is a visual artifact, an HTML page in the house style. The "best for skill" preference also yields the visual artifact, since "a pulse is scanned, not filed."